Tidying the history before each call seemed harmless to the developer of a spreadsheet-auditing agent: expired one-turn reminders were dropped to keep the array neat. The agent runs on a model with preserved thinking and resends its thinking blocks, and some requests began returning 400 errors.

The reminders are turn-scoped system messages in the Claude Messages API (`clear_at: "next_user_message"`, in beta with the `mid-conversation-system-clear-at-2026-08-21` header). Once a later user message exists, such a message is cleared: the model stops receiving its text, but it remains part of the conversation history. On models with preserved thinking, leaving it in the array keeps the conversation before a later thinking block unchanged, so later thinking blocks stay valid.

Dropping the message, changing when it clears, or rebuilding it with a fresh timestamp makes every later thinking block fail the prefix check, and the request can get a 400 error. The fix is to resend cleared messages verbatim.